`version` is a string field in `plugin.json`, the manifest of a Claude Code plugin. It follows semantic versioning, a format of three numbers written as MAJOR.MINOR.PATCH, and the plugin-dev plugin's manifest reference uses `"2.1.0"` as its example. When the manifest does not specify a value, the default is `"0.1.0"`.

```json
{
  "version": "2.1.0"
}
```